**Quick worry before my team adds Didit to Claude: could someone use Claude to do things in Didit that their own account isn't allowed to do?**

Didit's listing in the Claude marketplace addresses this directly. It states, "Every action runs as the authenticated user and respects your existing Didit roles and permissions." By that description, when Claude acts through the Didit MCP server, which is its connection to Didit's identity and fraud stack, it acts as the person who authenticated. The roles and permissions that your team already has in Didit continue to apply to those actions, whether the request concerns a verification session, a case or a blocklist.